**Q: Our MCP SEP is `in-review`. When will it actually be looked at? I figured it's first come, first served.**

A: Not quite. Release managers order the review queue for Model Context Protocol Specification Enhancement Proposals (SEPs) by roadmap alignment first, and then by the date on which each proposal became ready for review. A SEP that fits the roadmap better can therefore go ahead of one that was ready earlier.

As for timing, Core Maintainers review `in-review` SEPs during the release cycle's review window, which runs from 6 months before release until the soft freeze date. Release managers publish the agenda and the proposal links 2 weeks before each meeting, so check there for your SEP.